`max_tokens` on the Claude API caps one response, and thinking tokens count toward that cap. Many Claude models think by default, so the value needs room for thinking even when the expected answer is a single word. Otherwise the response can end before any text appears. Billing follows the tokens actually generated, not the size of the cap, and a lower effort setting (which governs how much the model thinks) usually generates fewer of them.